**A coworker told me Claude Code in the Claude desktop app is only for Enterprise customers. I'm on Pro, so am I out of luck?**

Your coworker is mistaken. Anthropic lists five plans whose users can access Claude Code on the Claude desktop app: Pro, Max, Ultra, Team, and Enterprise. A Pro subscription therefore qualifies, just as an Enterprise one does. The desktop app is one of several places to steer and review Claude Code's work, alongside the terminal, an IDE, Slack, and the web.